Keeping work, context and next steps connected across conversations and assistants is the stated purpose of one plugin in the Claude marketplace. Its listing frames this as task management that sits between a user and that user's agents. The plugin is called Taskaid. Satria Technologies Private Limited is named as its maker, and the marketplace entry is marked "Anthropic verified."